Setting `"error"` on `prefix_mismatch_behavior` tells the Claude API to fail loudly: a request is rejected when a replayed thinking block doesn't match the system prompt, tools and messages it was produced after. This applies to models with preserved thinking, among them Claude Mythos 5.1 and Opus 5.5+. The value suits a harness in which a mismatch can only mean a bug. It has one hard limit. While any cause of mismatches has been measured but not yet fixed, production must not run with `"error"`.